**Q: If I send a PKCE challenge to Zoom's authorize URL and leave the method off, it falls back to plain, correct? And what else is optional there?**

Correct. The zoom-oauth skill in the Zoom plugin lists `code_challenge_method` as accepting `S256` or `plain`, with plain as the default, so `S256` has to be set explicitly. It is one of three optional parameters on the request to `https://zoom.us/oauth/authorize` in the authorization code flow. The second is `code_challenge`, which is used for PKCE (Proof Key for Code Exchange, meant for public clients that can't keep secrets). The third is `state`, which provides CSRF protection and maintains state through the flow.